An invalid RTMS session ID is status code 40 in Zoom RTMS, named `STATUS_INVALID_RTMS_SESSION_ID`. An invalid client ready ack is 41, `STATUS_INVALID_CLIENT_READY_ACK`, and an invalid event subscription payload is 42, `STATUS_INVALID_EVENT_SUBSCRIBE`. An invalid transcript source language is 43, which the `RTMS_STATUS_CODE` table in the partner-built Zoom plugin for Claude writes, with "SROUCE" spelled that way, as `STATUS_INVALID_MEDIA_TRANSCRIPT_SROUCE_LANGUAGE`.